**Q: Training finished. What now, and how do I tell whether the datasets actually integrated?**

The last step of the sysVI workflow in the scvi-tools skill of Anthropic's bio-research plugin extracts the trained model's latent representation and stores it in `adata.obsm["X_integrated"]`. It builds the neighbor graph on that representation, computes a UMAP embedding for visualization and runs Leiden clustering. To check integration, it plots the UMAP colored three ways: by system (the technology label, such as 10x or Smart-seq2), by Leiden cluster and by cell type.

```python
adata.obsm["X_integrated"] = model.get_latent_representation()

sc.pp.neighbors(adata, use_rep="X_integrated")
sc.tl.umap(adata)
sc.tl.leiden(adata)

sc.pl.umap(adata, color=["system", "leiden", "cell_type"])
```

In this code `sc` is scanpy and `model` is the model trained in the previous step of the workflow.